Organization roles on Claude Platform govern three kinds of key creation: service account keys, keys for the default workspace, and keys scoped to the organization. The default workspace is the one that every organization has, and it keeps no member list of its own. An organization-scoped key chooses its workspace through a workspace ID header on each Claude API request. For any of these three kinds, the member's role in the organization determines whether that member can create the key.